Workflows for the Claude Code GitHub Action need a credential, and quick setup with `/install-github-app` offers two: a pasted API key, or a long-lived token created with a Claude subscription. You won't be asked at all if Claude Code already holds an API key, because setup uses that one. By default, Claude Code stores the credential as a repository secret. A subscription token goes under `CLAUDE_CODE_OAUTH_TOKEN`, while an API key is saved as `ANTHROPIC_API_KEY`.